Preparing a workshop for new integration developers, Farah has two hours and must decide which parts of the protocol deserve attention. She wonders whether folder hints, server-requested model completions and log forwarding belong on the agenda. In the Model Context Protocol (MCP), these are Roots, Sampling and Logging.

SEP-2577, created on 2026-04-14, gives her a reason to mention them only briefly. The proposal reported that a core contributor meeting identified these three as the features with the weakest adoption-to-complexity ratio, and it deprecated them on that basis. According to the proposal, each has viable alternatives outside the protocol, and none is critical to the resource, tool and prompt interaction model that defines MCP. Farah builds the workshop around resources, tools and prompts, and adds one slide noting that the three features are deprecated.